**Claude in Amazon Bedrock from Ruby**

Tenants send rambling repair requests to a property-management app written in Ruby, and the landlord wants each one condensed to a line, with model usage billed through the company's AWS account. Claude in Amazon Bedrock fits, since it offers the Messages API on the `bedrock-mantle` endpoint with AWS-native authentication and billing. In the Ruby SDK the class is `Anthropic::BedrockMantleClient`, loaded by `require "anthropic"`. Run `bundle add anthropic` and `bundle add aws-sdk-core`, give the constructor an `aws_region`, and send a test message. Claude Opus 5.5, used here, has access criteria listed under Amazon Bedrock model access in the AWS console.

```ruby
require "anthropic"

client = Anthropic::BedrockMantleClient.new(aws_region: "us-east-1")

message = client.messages.create(
  model: "anthropic.claude-opus-5-5",
  max_tokens: 1024,
  messages: [{role: "user", content: "Hello, Claude"}]
)

text_block = message.content.grep(Anthropic::Models::TextBlock).first
puts text_block.text if text_block
```